A developer of an MCP App, the interactive interface that a Model Context Protocol (MCP) server returns to a chat, may find that `sendOpenLink` is turned off or that only some tools are callable in a given host application. Those limits are the host's decision, since the host determines which capabilities the app can reach. Every message between the app and the host travels over one channel, the postMessage API.